Before submitting code to the Anthropic SDK for Rust, a contributor is expected to format it and lint it. The repository anthropics/anthropic-sdk-rust has one script named for each of those jobs:

```sh
./scripts/format
./scripts/lint
```

According to the code style part of the contributing guide, the project's formatter is rustfmt and its linter is Clippy.